**I'm new to supporting this add-in. Is telling people to log out and back in to Claude for Outlook a harmless first step?**

It isn't harmless. When a user logs out of Claude for Outlook, three things are deleted: their saved Outlook conversations, their writing style, and what Claude has learned about their writing. Tell users about that loss before you ask for a new sign-in to fix an LLM gateway connection or a Foundry direct connection (where the add-in calls your Microsoft Foundry resource directly). It's often avoidable as well. On a gateway with `gateway_api_format: anthropic`, reopening the Claude pane picks up a changed model list. On Foundry direct, a user whose message already works and who doesn't need the model menu can skip signing in again.